A recipe importer built on Claude Opus 4.5 uses an old trick to get JSON. It ends each Messages API request with an assistant message holding only an opening brace, so the model carries on from there:

```python
messages=[
    {"role": "user", "content": "Extract the ingredients as JSON."},
    {"role": "assistant", "content": "{"},
]
```

That technique is called prefill: the developer writes the start of the assistant's turn. Claude Opus 5.6 returns a 400 error for any request whose final message is a prefilled assistant turn, so this Python code fails once the model is `claude-opus-5-6`.

Code coming from Claude Opus 4.5 or Claude Opus 4.1 has two replacements. Structured outputs let the request supply a JSON schema in `output_config.format`, which suits the ingredient list. Instructions in the system prompt are the other option, such as a line telling the model how its reply should begin. Either way, the prefilled assistant message is removed.